`/litigation-legal:demand-intake`, `/litigation-legal:demand-draft` and `/litigation-legal:demand-received` are the three demand-letter commands in the litigation-legal plugin of Anthropic's Claude for Legal. Demand-intake collects the context needed before drafting: parties, facts and leverage. Demand-draft writes the demand letter, applies an FRE 408 gate and produces .docx output. Demand-received triages a demand that has come in, setting out options and running a portfolio cross-check. Each result is a draft for attorney review.